**Help-desk replies: four requests for Claude Code usage data**

An internal tooling consultant answered these messages from client teams. Each concerns the Claude Code Analytics API, the Admin API endpoint that returns daily aggregated Claude Code metrics.

**From a team on Claude Platform on AWS: "Where do we point our script?"**
The Claude Code Analytics API is available on the Claude API. On Claude Platform on AWS, open the Claude Console and view Claude Code usage on the **Usage** page instead.

**From a Claude Enterprise administrator: "I have an Admin API key. How do I see what our claude.ai users did in Claude Code?"**
That activity is reported by a different service, the Claude Enterprise Analytics API, and it takes a different key: an Analytics API key. Admin API credentials are what the Claude Code Analytics API requires.

**From two people who cannot obtain an Admin API key.**
The first belongs to an organization on the claude.ai Team plan; the Admin API isn't available to such organizations. The second is a freelancer with an individual Claude Console account, which can't create an Admin API key. The freelancer has a way forward: set up an organization first, on the Console's Organization settings page (`platform.claude.com/settings/organization`).

**From a lead on the Claude API: "The Console's Analytics dashboard is too coarse. Must we adopt OpenTelemetry?"**
Not necessarily. That dashboard is the basic view and the OpenTelemetry integration is the more complex route, but a third option lies between them. The Claude Code Analytics API offers finer detail than the dashboard without OpenTelemetry's complexity, so try it first and see whether its daily metrics answer your questions.